To keep an MCP tool's schema flat while showing one result differently from many, the decision can be made in the widget's own JavaScript. The widget checks the item count: `items.length === 1` leads to a detail/PDP layout, and a count `> 1` leads to the horizontally scrolling carousel of cards. The `build-mcp-app` skill in the mcp-server-dev plugin of anthropics/claude-plugins-official recommends this in its widget-templates reference, where it is called "Layout-fork by item count" and listed among the patterns that tested well.